**Q: So my MCP server logs users in and hands out tokens, right?**

A: Not in its role as an MCP server. Model Context Protocol (MCP) authorization over HTTP-based transports involves three parties with separate jobs:

- The **MCP server** is an OAuth resource server. It validates access tokens and doesn't issue them.
- The **MCP client** is an OAuth client that acts on behalf of a user.
- The **authorization server** authenticates the user and issues tokens for your MCP server.

Login and token issuance therefore belong to the authorization server. The split concerns roles and not hosting: the authorization server can be a separate service, or it can be hosted together with the MCP server.